Exploring a dbt project's lineage, sources, macros, exposures and seeds from Claude relies on seven discovery tools. Macros have two of them, `get_all_macros` and `get_macro_details`, and exposures also have two, `get_exposures` and `get_exposure_details`. Lineage, sources and seeds have one each: `get_lineage`, `get_all_sources` and `get_seed_details`. These tools belong to the dbt plugin for Claude, listed at claude.com/marketplace/plugins/dbt.